**DeFi positions in tres-asset-balance-validation**

The tres-asset-balance-validation skill (TRES Finance plugin for Claude Code) shows the underlying tokens of DeFi positions, meaning LP, staking and lending positions, as individual rows in a dedicated purple area of its report. Where TRES position data is available, it compares the TRES Finance amount with the DeBank amount. The skill says minor discrepancies on active LP positions are expected, since TRES and DeBank take their snapshots at different times.